**New to Bedrock here. What do I put in the model field when I update my Claude agent, and how do I control where it runs?**

For Claude Managed Agents on Amazon Bedrock (beta), the `model` parameter of the Update Agent endpoint takes an inference profile ID. An example is `us.anthropic.claude-sonnet-5-5`. The start of that ID is a geography prefix, such as `us.`, `eu.` or `global.`, and it determines where the model runs.

You can send the ID in either of two forms. As a plain string:

```json
{"model": "us.anthropic.claude-sonnet-5-5"}
```

Or as the `id` field of an object:

```json
{"model": {"id": "us.anthropic.claude-sonnet-5-5"}}
```

Keep the prefix in place, because Bedrock answers an ID without one with a 400 error.